Priyanka, privacy counsel at a logistics firm, has just finished assessing a route-planning model. The assessment turned up a legal duty from a recently passed rule, and she isn't sure how far that rule reaches into the rest of the company's systems.

This is one of the handoffs built into the ai-governance-legal plugin in Anthropic's claude-for-legal repository. The plugin's aia-generation skill produces AI impact assessments (AIAs), which flag regulatory obligations for particular systems. Those flagged obligations feed the reg-gap-analysis skill in two cases: when the regulation is new, or when it is uncertain whether the system is covered.

Priyanka's case meets both conditions, so she takes the obligation to `/ai-governance-legal:reg-gap-analysis`, naming the regulation or pasting its text. The skill compares the requirement with her company's current AI governance posture and returns a gap list with a remediation plan, as a draft for attorney review.